Coinbase, the cryptocurrency exchange that built agentic customer support systems powered by Claude, saw its platform give rise to further tools inside the company. Anthropic's guide "Building Effective AI Agents" reported that the platform had spawned 35-50 internal AI applications, and it said this was transforming how Coinbase serves millions of users globally.